**I've got a wallet address and want to see what's in it and what's gone in and out. What can Claude pull up with Etherscan connected?**

Quite a lot of the wallet's history is reachable. With the Etherscan connector, Claude can look up the native coin balance of any address and its token transfer history for the ERC-20, ERC-721 and ERC-1155 token standards. It can also retrieve three kinds of transaction history: normal, internal and token-transfer. The connector's wallet-related tools include:

- `get_native_balance`
- `get_token_transfers`
- `get_transactions`
- `get_internal_transactions`

All of these only read public blockchain data, so checking an address this way changes nothing onchain.